**The PowerShell tool on Windows in Claude Code 2.1.126**

The PowerShell tool in Claude Code affects which shell comes first on Windows. With version 2.1.126 (May 1, 2026), Claude Code began treating PowerShell as the primary shell instead of defaulting to Bash, on the condition that the PowerShell tool is enabled. That release also started detecting PowerShell 7 in three more installation forms: through the Microsoft Store, from an MSI without PATH, and as a .NET global tool.